Some sales work is needed a single time, and some has to repeat whenever a new lead arrives or a meeting is booked. The one-time case can be handled from a chat, while the repeating case can be set up as an automation that runs for each new lead or booked meeting. Both modes are described in the Claude marketplace listing for the Zapier for Sales plugin.